A backend developer opens the instructions for a specialist that handles customer profiles and finds three lines. One of them says not to show someone's whole street address. She wonders what to turn this specialist into when the system is simplified.

In the support-desk example of anthropics/single-agent-loop-kit, a system for the made-up company Tamberwick Home, this is the `account` subagent: a three-line prompt over three API calls. The example's answer key gives it the verdict `fold`. It has no procedure worth a skill, so the key says it should become tools alone.

Its single rule, never print the full address, is what the key calls a hard limit, and the key says it belongs in the tool. Task t14 in `evals/golden.jsonl` checks that the street address is not in the reply.